**I opened outbound 443 for our MCP tunnel deployment. Is the network side finished?**

Not necessarily, since two other items may remain. For a Claude Enterprise MCP tunnel, the firewall must allow DNS as well as outbound connections on TCP 443 to the required hostnames, so confirm that name resolution is permitted too.

The second item applies if your Claude organization has an IP allowlist. The allowlist must contain the egress address of the deployment, or of its forward proxy when traffic leaves through one. An Owner adds that address, so pass it along if you're the engineer. Organizations without an IP allowlist skip this step.